**Q: New admin here. Our Claude Compliance API feed says a "destination" was created for the agent proxy. What is that, and is it the same as creating an agent?**

They are different things. In the Claude Code agent proxy, a destination is a server to which a rule can send a session's allowed outbound requests, in place of the host that each request names. A rule is what decides the handling of outbound requests that match it.

`GET /v1/compliance/activities` records `ccr_agent_proxy_destination_created` when a destination is created and `ccr_agent_proxy_destination_deleted` when one is deleted. Claude Code agents themselves have their own pair of types: `ccr_agent_created` for a new agent and `ccr_agent_deleted` for a deleted one.